In a Ruby app for scheduling yoga classes, a developer has been writing nested hashes to describe functions to Claude and wants something closer to ordinary Ruby classes. The Anthropic Ruby SDK's tool runner, a beta helper that runs tools when Claude calls them, accepts tools written as subclasses of `Anthropic::BaseTool`.

Such a class has three parts. `doc` sets the tool description, `input_schema` names the class listing the expected parameters, and `call(input)` contains the implementation.

```ruby
class FindClassInput < Anthropic::BaseModel
  required :day, String, doc: "Day of the week"
end

class FindClass < Anthropic::BaseTool
  doc "Find yoga classes on a given day"
  input_schema FindClassInput

  def call(input)
    "Morning flow on #{input.day}"
  end
end
```

No schema hash has to be written by hand, because the SDK automatically turns this definition into the appropriate JSON schema format. An instance, `FindClass.new`, is what the runner receives.